**Question:** Newbie here, using the Anthropic Python SDK. I'd like to log how big my compacted chat is now versus originally. Which call and which fields?

**Answer:** Call `client.beta.messages.count_tokens` with the same beta header and edit that threshold compaction uses (the feature is in beta), along with `model` and `messages`:

```python
count_response = client.beta.messages.count_tokens(
    betas=["compact-2026-01-12"],
    model="claude-opus-5-6",
    messages=messages,
    context_management={"edits": [{"type": "compact_20260112"}]},
)

current = count_response.input_tokens
original = count_response.context_management.original_input_tokens
print(f"now: {current}, originally: {original}")
```

`input_tokens` sits at the top level and gives the current tokens, with any existing `compaction` blocks (the summaries of older context) applied. The original tokens are nested one level down, under `context_management.original_input_tokens`. Logging this way doesn't alter the conversation's summaries, because token counting does not trigger new compactions.